Marcus ghostwrites LinkedIn posts for two executives, and nothing goes out until each of them has signed off. He loses track of which drafts are still waiting, and he sometimes needs to leave a note for the designer about a post.

His team uses Ordinal, a social media platform, and the Ordinal connector lets Claude work inside that workspace. One of the abilities on its Claude marketplace listing is to request and track approvals and to leave comments for the team. Marcus can ask Claude to request approval on a draft, check where approvals stand, and leave the designer a comment, without leaving the conversation.

Three of the connector's tools are named for approvals and comments:

```
ordinal_list_approvals
ordinal_manage_approvals
ordinal_manage_comments
```